Commits from outside contributors can arrive in a repository through a bot, as they do with a mirror or import bot. A bot like that should stay off the list of bots whose pull requests Claude works on. The test for any bot is whether its pull requests deserve the same trust as those of a teammate with write access. Only a bot that passes belongs on the list for PR Steward, the Claude feature that pushes fixes to pull requests, and bot lists apply to repositories on github.com.